A moving company lets customers describe their belongings, then builds an inventory for the quote with `claude-sonnet-5-6`. A customer lists a piano, a sofa and six boxes, but the JSON holds only the piano. Each entry has `item`, `room` and, last, a long `handling_notes` text.

In JSON outputs, the part of Claude's structured outputs that shapes a reply to a schema, property order can matter. An array can stop after its first item when the last property of each item is long free text, such as a note.

The fix has two parts. Make `handling_notes` required, allowing `null` if the input might lack it, as it would for plain boxes. Then list a short required property after it. Reordering each entry to `item`, `handling_notes`, `room`, with `room` required, means that no item ends on the long text.